Every OAuth credential at a translation agency gets a quick validity call after setup. The newest one, for a glossary agent, answers with `400`, and the developer starts hunting for a typo.

The `400` is expected. The Claude Managed Agents validation endpoint for OAuth credentials can't test a `wag` credential, the vault entry used by workload authorization grants (beta, self-hosted deployments), so it returns that error.

A grant is checked with sessions instead, in order: one with only the `wag` vault, one with no vault, one with an agent unknown to the authorization server, one with a test vault adding an existing scope that the agent can't have, and finally a look at the server logs for the last two sessions. If any step fails, the developer fixes the cause, waits 5 minutes, and repeats every step in new sessions before agents rely on the grant.